The SlickTrip plugin for Claude, a travel price-tracking plugin in the Claude marketplace, supports four kinds of lookup. Users can search flights and hotels with live prices. They can view a calendar that shows the cheapest days for a route. They can check which seats are still open on a specific flight. They can also read a trip that someone else shared with them.